The `max_connections` key under `server` (environment variable `CMA_SERVER__MAX_CONNECTIONS`) limits the simultaneous connections on `server.addr`, the listen address of a self-hosted Claude Managed Agents server. Its default of `0` means no limit. Once a nonzero limit is reached, each new connection waits until another one closes or its client gives up. Event streams, worker polls, and health probes are all counted. On Kubernetes, a pod whose probes wait too long is restarted by the kubelet.

```yaml
server:
  max_connections: 0
```